**Q: Been writing Rust for years, first time touching the Anthropic crate. How do I build a client for Claude on Bedrock, and how do I pull the text out of the reply?**

Add the crate with `cargo add anthropic --features bedrock`. The module for Claude in Amazon Bedrock (the Messages API on the `bedrock-mantle` endpoint) is `anthropic::platforms::bedrock_mantle`. Start from `bedrock_mantle::ClientBuilder::from_env()`, set the region and build. `MessageCreateParams::new` takes the model ID, the messages and the token limit, in that order, and `message.text()` returns the reply text.

```rust
use anthropic::{
    platforms::bedrock_mantle,
    types::messages::{MessageCreateParams, MessageParam},
};

let client = bedrock_mantle::ClientBuilder::from_env()
    .region("us-east-1")
    .build()?;

let question = MessageParam::user("Hello, Claude");
let params = MessageCreateParams::new("anthropic.claude-opus-5-5", [question], 1024);
let message = client.messages().create(params).await?;
println!("{}", message.text());
```

The call is async, so also run `cargo add tokio --features macros,rt-multi-thread`. The example uses Claude Opus 5.5, whose access criteria are in the AWS console.